The Community Moderator Nomination Checklist in SEP-2148 (MCP Contributor Ladder, created 2026-01-15) is used to nominate someone for the Model Context Protocol project's moderation role, which focuses on Code of Conduct enforcement. The sponsor must be a Core Maintainer or Lead Maintainer and must vouch for the nominee's discretion and fairness.

```
**Nominee:** [GitHub handle]
**Sponsor:** [GitHub handle, must be Core Maintainer or Lead Maintainer]

**Requirements:**
- [ ] Member status
- [ ] Links to demonstrated good judgment and composure in community interactions
- [ ] Confirmed understanding of the MCP Code of Conduct and community guidelines

**Sponsor Attestation:**
- [ ] Sponsor confirms nominee can handle sensitive situations with discretion and fairness
```